**My C++/CLI wrapper owns a native SDK object and a native event handler. I was planning to delete the handler before the SDK object. Correct?**

Correct, by the finalizer pattern in the Zoom plugin's UI Integration Guide for Zoom Video SDK Windows. The finalizer `!ManagedWrapper()`, which the garbage collector calls if Dispose wasn't called, cleans up in reverse order of creation. It deletes the native event handler first, then shuts down the native SDK object and deletes it. Each pointer gets a null check before deletion and is set to `nullptr` afterward.

```cpp
!ManagedWrapper() {
    if (m_pHandler) {
        delete m_pHandler;
        m_pHandler = nullptr;
    }
    if (m_pNative) {
        m_pNative->shutdown();  // SDK cleanup
        delete m_pNative;
        m_pNative = nullptr;
    }
}
```